Grouping refusals by model seemed simple to Lucía, an analyst at a tutoring company, until her table showed names in two styles: some rows held the alias her app sends, and others held full identifiers.

The names come from the `fallback` block in beta Messages API (`POST /v1/messages`) responses, which marks where one model hands over to another. Its `from` field (`BetaFallbackInfo`) names the model that declined at that hop, and the format depends on which model it was. When the requested model declined, `from.model` echoes the top-level `model` string the caller sent, whether alias or canonical. When a fallback model declined, `from.model` is that model's canonical id.

Since her app sends an alias, Lucía's rows for the requested model carry the alias. She should expect both forms in `from.model` and map them before grouping.